A marketing coordinator wants to discount a tinted moisturizer across all six shades and also fix a typo in its description. She would rather not enter each shade by hand.

The merchant agent in Anthropic's commerce-agents repository lets both writes name either the family (the product with options) or a single variant. A promotion on the family id expands to one line per variant, each with its own before and after value. Every line counts toward the items-per-change limit, so her six shades use six items. A content edit on the family id edits the shared content. Where a backend's variants share the family's content fields, the backend refuses those fields on a variant, as the retail example does. In such a store she corrects the typo on the family, not on one shade.